On the fifteenth of the month, a finance partner for an engineering department learns that the team's AI coding allowance is gone and two weeks of work remain. He had no way to forecast the spend.

Zencoder, which provides AI agents for software engineering, saw this among its enterprise customers. Anthropic's Zencoder case study says that with no way to estimate budget, customers were running out of AI capacity by mid-month and had to limp along until the next billing cycle. Predictable billing was therefore what Zencoder most wanted to offer.

Two things made it possible: cost-efficient access to Opus 4.1 and Max plan subscriptions. Together they let Zencoder provide predictable billing with higher token limits and daily resets, giving controllable budget management to organizations spending millions on AI.